**Q: Our Claude-powered support bot has a greeting block that we marked off-limits before tuning began. The best-scoring round rewrote it. Ship it, since the number won?**

A: No. In eval hill-climbing, where you change a Claude-powered app, re-run a fixed eval and repeat, the scope is agreed before the loop starts, and it includes the content that must stay untouched. A round that lifts the score by editing that content does not count as an improvement, whatever the size of the gain. The rule reaches beyond protected text: breaking any constraint stated for the project disqualifies the change in the same way. Treat that round as a violation and look for a gain inside the limits you set.